Ravi's team reaches Sonnet on Amazon Bedrock through an inference profile ARN, so the model name in Claude Code is a long identifier. After an upgrade he finds that sessions carry a briefer set of built-in instructions than before, and he wants the complete set back.

The cause is a change in Claude Code 2.1.312 (October 27, 2026). On Bedrock, Vertex, Foundry and Mantle, that release switched to the shorter system prompt for model names Claude Code doesn't recognize. Custom deployment names and inference profile ARNs fall into that group, even when Sonnet or Haiku sits behind them. To keep the full system prompt, Ravi sets one variable to `0`:

```bash
CLAUDE_CODE_SIMPLE_SYSTEM_PROMPT=0 claude
```

A colleague using a custom deployment name on Foundry would use the same setting.